**The shell command hooks in my `.claude/settings.json` stopped loading after I changed some options in my Claude Agent SDK app. What controls that?**

The option is `setting_sources` in Python and `settingSources` in TypeScript, and it determines which settings files the application loads. Default `query()` options load shell command hooks from settings files. Once you set the option yourself, it must include the source that holds your hooks. The `project` source loads `.claude/settings.json`, hooks included.

Python:

```python
options = ClaudeAgentOptions(
    setting_sources=["project"],  # Loads .claude/settings.json including hooks
)
```

TypeScript:

```typescript
const options = {
  settingSources: ["project" as const] // Loads .claude/settings.json including hooks
};
```